Rafael connects a school's scheduling assistant to two outside tool servers, and both offer a tool called `search`. When he rebuilds the conversation history, he writes the server's name into the tool's arguments so that he can tell the calls apart. The beta Claude Messages API makes that trick unnecessary for MCP servers, which supply tools over the MCP standard. The `mcp_tool_use` input block has a required `server_name` field holding the name of the MCP server. It also requires `id`, `name` and `input`, where `input` is a map, and it accepts an optional `cache_control`.

```json
{
  "type": "mcp_tool_use",
  "id": "<tool call id>",
  "name": "search",
  "server_name": "calendar",
  "input": {"query": "parent evening"}
}
```

With `server_name` set on every block, Rafael can remove his extra marker from `input`.